`broker` is the value of `inferenceFoundryAuthFlow` that makes Claude Desktop on 3P with Microsoft Foundry sign users in to Entra ID through the operating system's identity broker. The app opens the operating system's native Microsoft account picker, where the user selects a work account or signs in to one. The dialog closes, the app closes its sign-in page, and nothing opens in the browser. Each device must meet the OS identity broker's platform requirements.